Signing in with Claude and the user profile endpoints at `/v1/user_profiles` are both unsupported for Claude in Microsoft Foundry. Each has an alternative outside Foundry. For Signing in with Claude, create your app in an organization on the first-party Claude API. For user profiles, create the profiles on the Claude API.